**Total beginner here. The PDF I want Claude to read is just sitting on my laptop. Must I host it somewhere to get a link?**

Hosting isn't needed. For a PDF on your local system, or any PDF without a URL, encode it as base64 (a text encoding of the file's bytes) and send that data in a `document` content block. In Python:

```python
import base64

with open("document.pdf", "rb") as f:
    pdf_data = base64.standard_b64encode(f.read()).decode("utf-8")

block = {
    "type": "document",
    "source": {
        "type": "base64",
        "media_type": "application/pdf",
        "data": pdf_data,
    },
}
```

A URL source is the fit when the PDF is already hosted online. Your platform decides which source kinds are available; on Amazon Bedrock, for instance, base64 is the only one, even for hosted files.